**`-e` and `--cwd` in the MCP Inspector**

The `-e` and `--cwd` options of `mcp-inspector` configure the process that the MCP Inspector spawns for a stdio MCP server. Each `-e` sets one environment variable, and the option can appear several times in the same command. `--cwd` sets the working directory of the process.

```bash
mcp-inspector -e API_KEY=abc123 -e REGION=us-east-1 --cwd ~/projects/my-server \
  node build/index.js
```

This command starts `node build/index.js` in `~/projects/my-server` with `API_KEY` and `REGION` defined.